**Does every new release of an MCP extension have to go past the core maintainers?**

*I help maintain an official Model Context Protocol extension and we have a bug fix ready. Do we need to write a new SEP and wait for core review?*

No. SEP-2133, the MCP extensions proposal created 2025-01-21 and now Final, lets extensions evolve independently of the core protocol, so a new version MAY be published without core maintainer review. Bug fixes, minor updates and non-breaking enhancements need no new SEP (the proposal document used for MCP changes); the extension repository's maintainers handle them. Breaking changes differ in one respect: they MUST use a new extension identifier, such as `io.modelcontextprotocol/oauth-client-credentials-v2`. The SEP records the design as accepted, and the current MCP specification is authoritative for later changes.